Skills in the `skills/` directory of anthropics/claude-code-playground, the Anthropic DevRel team's unofficial GitHub playground, are shared as-is and may move later. The directory's README names two possible destinations. One is anthropics/skills, which holds official example skills and the Agent Skills spec. The other is anthropics/claude-plugins-official, which holds installable plugins. A move is described only as a possibility.